**Why add output tokens when estimating context size for compaction? And does turning on prompt caching change the math?**

The reply Claude just wrote gets sent back in your next request, so it counts. For deciding when to trigger on-demand compaction on the Claude API (beta header `compact-2026-09-04`), the basic estimate is the last response's `input_tokens` plus `output_tokens`.

Caching does change it. With prompt caching, `input_tokens` covers only the tokens after the last cache breakpoint, so the cached part must be added from two more fields. In the Python SDK:

```python
u = response.usage
estimate = (
    u.input_tokens
    + u.output_tokens
    + (u.cache_read_input_tokens or 0)
    + (u.cache_creation_input_tokens or 0)
)
```

Compare `estimate` with a limit you set under the model's context window.